A freelance motion designer has installed a command-line tool for generating ads and wants to know which of its video models is meant for inexpensive, film-like movement. The QuickDesign skill, which accompanies the @quickdesign/cli tool in the anthropics/claude-plugins-community repository, has a model page that answers this: Kling 3 Pro, described there as a cinematic motion model. The page's header gives the identifiers she needs to recognise it:

```
slug: kling-3-pro
category: video_generate
provider: fal
status: budget
```

The slug `kling-3-pro` is the name she types in commands such as `quickdesign cost kling-3-pro -d 5`. The category `video_generate` files it among the video generation models, `fal` is the listed provider, and the status "budget" marks it as the lower-cost option the skill suggests for simple loops, b-roll and clips without a spoken script.